**Q: Which clauses does Anthropic's dpa-review skill go through in every data processing agreement?**

The dpa-review skill, found in the privacy-legal plugin of the claude-for-legal GitHub repository, has Claude walk every Data Processing Agreement (DPA) clause by clause through nine core terms:

1. Roles
2. Processing scope
3. Subprocessors
4. Security measures
5. Breach notification
6. Audit rights
7. International transfers
8. Deletion/return
9. Liability

For each of the nine, the skill's table sets out what to look for and the common fights with a counterparty. Seven terms also map to a field in the team's DPA playbook; roles and processing scope have none.